A lab automation engineer has an export from a cell counter with dozens of columns: serial numbers, sample names, temperatures, counts. She has to convert it into a standard structured format and does not know where each column belongs.

The Field Classification Guide is written for this job. It is a reference file in the instrument-data-to-allotrope skill of Anthropic's bio-research plugin, kept in the GitHub repository anthropics/knowledge-work-plugins at `bio-research/skills/instrument-data-to-allotrope/references/field_classification_guide.md`. The guide helps classify instrument data fields into the correct document locations when raw instrument output is mapped to the Allotrope Simple Model (ASM) structure.

She works through the export column by column. The guide groups fields into categories such as device information, software information, sample information, device control settings and raw measurement data, and these categories come with tables of ASM field names and placement rules.